**Claude API key placement with self-hosted sandboxes**

The Claude API key is the credential for creating sessions and reading queue stats when you use self-hosted sandboxes in Claude Managed Agents (beta) on the Claude API. Use it from your own machine, through the `ant` CLI or an SDK installed there. Keep it off the worker host, meaning the machine where the agent's tool calls execute, because those tool calls could read the key.